**`--threshold` and `--max-cost-usd` in `claude plugin eval`**

`--threshold <0..1>` sets the passing score for `claude plugin eval`: if any case scores below it, the command exits 1. The default is `1.0`. `--max-cost-usd <usd>` limits spending. Once spend reaches the amount, the command stops before the next run, exits 2, and reports partial results. There is no limit by default. Both need Claude Code v2.1.269 or later.

```bash
claude plugin eval --threshold 0.8 --max-cost-usd 5
```